**I shared a plugin in Claude and assumed it would be active for my teammate right away, but she says it's off. Did the share fail?**

Probably not, since many shared Claude plugins arrive turned off and stay that way until the recipient turns them on. On a Team plan, that applies to anything you share. On an Enterprise plan, it applies to a plugin that has more than one skill, or that includes commands, agents, hooks, or connectors. Anything that reaches a person only through a user group also stays off. Ask your teammate to open the plugin and turn it on.